**One of our engineers is in two Claude Enterprise groups with different spend caps. I assume she gets the higher one, the same way the broader permission always wins?**

Not necessarily. Permissions in Claude Enterprise follow a union rule where the broader grant always wins, but spend caps do not work that way. When a member belongs to two groups that both carry a cap, an organization-wide setting called Multi-group spend limit decides which one applies. You find it under Spending defaults, and you choose whether the higher or the lower group cap wins. Because it is one setting for the whole organization and the choice is yours, set it deliberately. Your engineer gets the higher cap only if that is the option your organization picked.